# Self-test: four MCP tunnel failures in Claude Enterprise

Each item describes an error from a tunnel stack, which runs on Helm or Docker Compose and includes a tunnel client and a proxy. Research preview tunnels count only on release 3.0.0 or later.

**1.** Helm reports `chart reference digest mismatch`. Your chart version and digest both match the MCP tunnel releases list, you have contacted the Anthropic account team, and a change can't wait. What do you edit?

**2.** A working stack sits behind a forward proxy, and the tunnel client begins logging `certificate signed by unknown authority`. Where do you start?

**3.** On Docker Compose, `config/tunnel-client.yaml` has three names under `servers`, and the proxy logs `no route for host`. Which file changes?

**4.** The tunnel client logs `invalid credential`, and you find that its connect token belongs to a different tunnel. What happens to that token?

## Answers

**1.** Drop `:<chart-version>` from the chart address and leave the verified digest in place. The registry's digest from the error isn't a substitute, since it can belong to a replaced chart.

**2.** Follow the forward proxy procedure, beginning with the choice of what the forward proxy inspects. At **Continue the deployment**, pick the case for a running stack. The case for a failed setup is for the same message in the setup log.

**3.** `config/mcp-proxy.yaml` changes. Every one of the three names needs a route there. Apply the change once the file is edited.

**4.** Replace the connect token on your install. The old token appears on the other tunnel's page in claude.ai. Revoke it only if no install of that tunnel uses it.